**Giving a Claude plugin to one group or to all members**

An administrator of a Team or Enterprise organization on claude.ai might want one plugin to reach every member and another to reach only certain user groups, while also deciding what members may add on their own. Managing plugins for the organization covers both needs. The choice of who gets a given plugin, made for everyone or for user groups with values such as **Required** or **Installed by default**, is called the plugin's availability.